**Accepting or rejecting a connector request**

Deciding on a connector request in an organization means a POST to /v1/organizations/connector_requests/{directory_connector_id} with either /approve or /deny appended, and a `BetaConnectorRequest` comes back in both cases. The signatures differ: acceptance needs the `directory_connector_id` and nothing more, while rejection can carry additional params after the ID. Anthropic's Python SDK offers these as the beta methods `client.beta.organization.connector_requests.approve(directory_connector_id)` and `client.beta.organization.connector_requests.deny(directory_connector_id, **params)`, called on the SDK client `client`.

```python
connector_requests = client.beta.organization.connector_requests
if accept:
    result = connector_requests.approve(directory_connector_id)
else:
    result = connector_requests.deny(directory_connector_id)
```